**How Claude Platform's Usage and Cost Analytics API shapes its results**

The Usage and Cost Analytics API (beta) reports an organization's history on Claude Platform through two endpoints. `GET /v1/organizations/analytics/usage` returns token and request counts, and `GET /v1/organizations/analytics/cost` returns spend in USD. Both break the history down by dimensions such as `model`, `workspace_id`, `api_key_id`, `service_tier`, `product` and `actor`.

The unit of a response is the row. A request names up to five dimensions in `group_by[]`, and each combination of their values becomes one row covering the whole requested range. Grouping by `model` and `workspace_id`, for example, yields a row for each model and workspace pair. Dimensions left out of the grouping come back as `null`. The `/cost` endpoint offers two further splits, `cost_type` and `token_type`, which do not use up any of the five slots. Filters are shared, so any filter works on either endpoint.

Time is an optional axis. The parameter `time_bucket_width` takes `1m`, `1h` or `1d` and has no default, and a request that sets it must also set `ending_at`.

Rows are ranked by `order_by`, largest first. Once a bucket width is set, `order_by=time` turns the result into a time series that begins with the newest bucket, and `order=asc` reverses it to begin with the oldest. A bucket with nothing in it produces no row.

Each cost row carries two money fields. `amount` is the cost after discounts and before credits, while `list_amount` is the list price. Both are decimal strings in cents, so an `amount` of `"1250"` means $12.50.